Catching a flawed AI approach before it becomes an enterprise-wide problem, and finding the successful patterns worth doubling down on, calls for qualitative insight as well as metrics, according to Anthropic. Every quarter, users should be asked what works, what frustrates them and which capabilities they wish they had. These surveys are part of the feedback loops that Anthropic's Enterprise AI Transformation Guide tells organizations to establish.